Code delivered to a browser can't hide a secret: a person using the page can read any credential inside it. For this reason, a Claude API credential shouldn't ship in a web app's browser code. Take a page with a "summarize" button. The button's request typically goes to the app's own server, the server calls the Claude API with the credential it keeps, and the browser never needs that credential. The component that does this job is the app's back end.